Not every circular reference is a mistake. Leveraged buyout (LBO) and 3-statement models often loop deliberately from interest to debt balance to cash and back to interest, and such a loop needs an iteration toggle that is present and functioning. An accidental loop gets different treatment: it is traced, and the way to break it is flagged. This guidance comes from the model-scope integrity checks of `audit-xls`, a skill in Anthropic's earnings-reviewer plugin in the anthropics/financial-services repository.